A new file that git doesn't track yet won't appear in a Claude Code cloud session built from an uploaded copy of your repository, and running `git add` on it beforehand is the fix. Uncommitted edits to tracked files do travel, apart from some credential, key, and git-filter-managed files on macOS, Linux, and WSL, and a full clone also sends its history across all branches. These rules describe the repository bundle that `claude --cloud` uploads.